`remove_thinking_blocks` is a Python helper in the Claude Cookbook's session memory compaction recipe that strips `<think>...</think>` blocks from text and returns the cleaned text together with the removed blocks. In the instant compaction class, both `_create_session_memory` and `_update_session_memory` pass Claude's summary through it, because those blocks are not needed in the session memory, the saved summary of the conversation.

```python
def remove_thinking_blocks(text: str) -> tuple[str, str]:
    import re
    matches = re.findall(r"<think>.*?</think>", text, flags=re.DOTALL)
    cleaned = re.sub(r"<think>.*?</think>\s*", "", text, flags=re.DOTALL).strip()
    return cleaned, "".join(matches)
```